**Getting more than 200 web searches in Claude Code**

When the 200 WebSearch calls of an interactive Claude Code terminal session aren't enough, you can lift the ceiling, though you can't remove it. Choose a positive whole number, for example `500`, and assign it to an environment variable:

```bash
export CLAUDE_CODE_MAX_WEB_SEARCHES_PER_SESSION=500
```

Some cap always stays in force, whatever value `CLAUDE_CODE_MAX_WEB_SEARCHES_PER_SESSION` holds.